To record that the intervention details of a draft protocol are finished, Claude changes two status fields, extends a list of finished protocol sections and refreshes the notes. The two status values end up as:

```json
"protocol_status": "intervention_complete",
"step_3_status": "completed"
```

The list is the `sections_completed` array. These edits happen after the intervention file has been written, and they all go into `waypoints/02_protocol_metadata.json`, as instructed by Step 3 of the clinical-trial-protocol skill in Anthropic's anthropics/healthcare repository.